Choosing where an uploaded file is mounted in a Claude Managed Agents session means pairing its file ID with a path such as `/data.csv`. In the Claude PHP SDK (1.0.0 or later for the code shown), that pair is built by `BetaManagedAgentsFileResourceParams::with()` from the `Anthropic\Beta\Sessions` namespace and listed under `resources` when the session is created.

```php
use Anthropic\Beta\Sessions\BetaManagedAgentsFileResourceParams;

$session = $client->beta->sessions->create(
    agent: $agent->id,
    environmentID: $environment->id,
    asyncTools: ['type' => 'enabled'],
    resources: [
        BetaManagedAgentsFileResourceParams::with(fileID: $file->id, mountPath: '/data.csv'),
    ],
);
```